**Q: I'm new to GitHub Actions and forking riv2025-long-horizon-coding-agent-demo. Which repository variables do I have to create?**

Nine, according to LEARNINGS.md in Anthropic's archived riv2025-long-horizon-coding-agent-demo repository. Repository variables are values that workflows read as `${{ vars.* }}`, and the list for all workflows to work is:

- `AWS_REGION`, used by all 5 workflows.
- `AGENTCORE_AGENT_ID` and `AWS_ACCOUNT_ID`, used by `agent-builder.yml` and `stop-agent-on-close.yml`.
- `AUTHORIZED_APPROVERS`, used by `issue-poller.yml`.
- `APP_CDK_STACK_NAME`, `SCREENSHOTS_BUCKET_NAME`, `PREVIEWS_BUCKET_NAME`, `PREVIEWS_CDN_DOMAIN` and `PREVIEWS_DISTRIBUTION_ID`, used by `deploy-preview.yml`.

The values for the last four (the two bucket names, the CDN domain and the distribution ID) come from the CDK outputs. `APP_CDK_STACK_NAME` takes a stack name such as `canopy-app-stack` or `myapp-stack`.